A header's `value`, `password`, `key` and `private_key` hold the secrets of Claude Tag Bundle credentials, and each is limited in bytes. A header's `value` (type `bearer`) and `password` (type `basic`) can be up to 8,192 bytes. `key` (type `gcp_service_account_key`) and `private_key` (type `oauth2_jwt_bearer`) can be up to 65,536 bytes. The Claude Tag API, in beta for Claude Enterprise organizations only, returns `400` with no error code for anything larger.